An Owner has handed a new setup token to the developer of a construction firm's project-tracking assistant. The firm's Claude Enterprise MCP tunnel runs on Docker Compose, and she needs to get that token to setup and know whether the run worked.

On the first host, from the deployment directory, she runs this and pastes the token at the prompt:

```bash
(
  printf 'Setup token: '; read -rs API_TOKEN; echo
  export API_TOKEN
  docker compose run --rm -T -e API_TOKEN setup </dev/null
)
```

This form is used when setup needs a token or when a new setup token was issued. The setup component writes its certificate authority (CA) and the proxy's server certificate to `data/`, keeping any CA it finds there.

A successful run is easy to confirm: the log ends with `init completed successfully`.